Omar leads engineering at a company on a Claude Team plan. Several developers have asked to continue their local Claude Code sessions from their phones, and a contractor who uses an API key wants the same thing.

The feature they want is Claude Code Remote Control, which connects claude.ai/code or the Claude mobile app to a session running on a developer's machine. It is available on Pro, Max, Ultra, Team and Enterprise plans. API keys are not supported, so the contractor's key will not work for it.

On Team and Enterprise plans there is one administrative step first: an Owner must enable the Remote Control toggle in Claude Code admin settings, at claude.ai/admin-settings/claude-code. If Omar is an Owner he can switch it on himself. Otherwise he asks someone who is, and the developers wait for that change before starting.